`ANTHROPIC_API_KEY`, `ANTHROPIC_AUTH_TOKEN` and `ANTHROPIC_PROFILE` are the three environment variables that the Claude Cookbook fraud-review notebook for MongoDB Atlas and Claude Managed Agents (published June 22, 2026) looks for as Anthropic authentication. Any one of them works; a profile can be, for example, the `ant` CLI's workload-identity federation. The check is soft: with none set, the Python notebook prints a warning and keeps going.

```python
from anthropic import Anthropic
from mongodb_on_cma import has_anthropic_auth  # the notebook's helper package

if not has_anthropic_auth():
    print(
        "warning: no ANTHROPIC_API_KEY / ANTHROPIC_AUTH_TOKEN / ANTHROPIC_PROFILE found; "
        "relying on the SDK / `ant` CLI to resolve credentials."
    )
client = Anthropic()
```